**Note to a teammate about to run a first prompt cleanup**

You are about to clean up our Claude agent's prompt to bring cost down, with the model frozen and the eval ready. Please do one thing first: write down a cost bar, along with the sentence "if the cleaned prompt does not come in under this bar, the prompt lever is exhausted here." That sentence is the falsifier. If the round misses, we record the finding and close the lever, and nobody schedules further edits that have no way to pay off.

A measured case shows why this matters. An agent's dated opener forced plan files, a re-read after every edit and the full test suite after every change. In audit it looked like an obvious saving, and the point prediction for the cleaned cell was a cut of about 32%. The cleaned opener saved nothing. Both cleanup cells landed above the ceilings of the 80% cost intervals registered for them in advance. Per-run cost there was bound by turn count and context growth, and the opener text was not the constraint.

Be careful too with how you read a bad result. It was tempting to say that the cleaned prompts cost more. Later, the incumbent (the configuration being challenged) was measured across runs with an identical config, and the cleaned cells fell inside its spread, which made "cost more" noise. The finding that held was the complete miss of the pre-registered interval. Compare any cost gap you see with our incumbent's own run-to-run spread before you describe it as a change.